About 2.2 million people make up the domestic workforce, by the Economic Policy Institute's estimate; most are women and many are immigrants. Roughly 400,000 of these nannies, house cleaners, and home care workers belong to a community built by one organization that seeks respect, recognition, and rights for them. That organization is the National Domestic Workers Alliance, which was 19 years old when Anthropic profiled it in a Claude case study.